# Questions and Answers on Parallel Agent Workflows

The answers below reflect Anthropic's Claude Platform article on common workflow patterns for AI agents.

**What is a parallel workflow?**
It distributes independent tasks across multiple agents that execute at the same time. The agents do not hand work to each other; each processes independently, and the outputs are then aggregated or synthesized. Anthropic notes the resemblance to the fan-out/fan-in pattern from distributed systems.

**What does it gain and what does it cost?**
Completion can be faster when tasks don't depend on each other. In exchange, multiple concurrent API calls raise the cost, and an aggregation strategy is required.

**Is speed the only reason to use it?**
No. Anthropic says the pattern enables separation of concerns, because different engineers can own and optimize individual agents independently. It adds that on complex tasks, a separate AI call per consideration often outperforms a single call handling everything.

**When does Anthropic recommend it?**
It fits work that divides into independent subtasks, or a problem that needs multiple perspectives. In sectioning, agents take different aspects, such as one processing queries while another screens for safety issues. In evaluation, each agent assesses a different quality dimension. In voting, several agents analyze the same content and their assessments are aggregated.

**Which examples are given?**
Anthropic names automated evaluations with different quality metrics per agent, code review divided by vulnerability category, and document analysis combining key-theme extraction, sentiment analysis, and factual verification.

**When should it be avoided?**
Avoid it if agents need cumulative context or must build on one another's work, if constraints like API quotas make concurrency inefficient, if contradictory results have no clear handling strategy, or if aggregation becomes too complex or degrades output quality.